**Q: How do I make a listener tell me that something happened, and can I flag some alerts as more important? This is the email-agent demo in claude-agent-sdk-demos.**

Call `context.notify(message, options?)` from the listener's handler. In Anthropic's email-agent demo, `context` is the `ListenerContext` object passed as the handler's second argument, and its `notify` method shows a notification to the user. The method returns `Promise<void>`, so await it. The optional second argument has the TypeScript type `NotifyOptions`, whose optional `priority` sets the priority for notification display and accepts `"low"`, `"normal"` or `"high"`.

```typescript
await context.notify("Notification message", { priority: "high" });
```

You can also leave the options out and pass only the message string.